**Can our cluster actually fence in these pods?**

A platform engineer runs Claude Code self-hosted runners as pods and wants their sessions to reach the outside only through one gateway. Her cluster hands pods IPv4 addresses only, so she assumes IPv6 doesn't matter.

The gateway is the self-hosted Agent Proxy (public beta), and the fence is the runner egress rule. On Kubernetes, that rule is a NetworkPolicy, so it works only with a network plugin that enforces ingress and egress policies. Her IPv6 assumption is wrong: the plugin must enforce them over IPv6 too, even where pods receive only IPv4 addresses. She can test this by adding the node's IPv6 addresses to the egress check script, the script that confirms the rule works.

She also reviews the other policies that cover these pods. Policies add up, so she removes any that allows the runner pods more.